`inferenceGatewayBaseUrl` is the Claude Desktop on 3P (third-party) key for the "Gateway base URL". Related gateway connection keys are `inferenceGatewayApiKey` ("Gateway API key"), `inferenceGatewayAuthScheme` ("Gateway auth scheme") and `inferenceGatewayAutoModeServerChecks` ("Server-side Auto mode checks"). A further Connection key, `inferenceStreamIdleTimeoutSec`, sets the stream idle timeout. Of these five managed-configuration keys, four also work with the Admin Console, and `inferenceGatewayApiKey` is the one without that badge.